**`workload_api` in the discovery provider's configuration**

`workload_api` is a block, with the fields `socket_path` and `trust_domain`, that makes the SPIRE OIDC Discovery Provider obtain its bundle through a SPIRE Agent's Workload API. The provider publishes the signing keys Anthropic uses to validate workload tokens for the Claude API. The block fits two cases: the provider should have no access to the Server API, or its node cannot reach the Server. The alternative connects to SPIRE Server's privileged API socket:

```text
server_api {
    address = "unix:///run/spire/sockets/private/api.sock"
}
```